Naming a project or leaving it out is how a company serving Claude to its customers on Amazon Bedrock separates Enterprise Frontier Safeguards (EFS) traffic from the rest. A request that names the end customer's EFS project and its linked user profile matches what Claude Platform's EFS pages call a workspace with EFS on. Omitting the project corresponds to their workspace without EFS. Leaving the project out by mistake is risky, since such a request can be served without EFS and return no error.